Amara's dashboard shows the tasks that her agent has running. When a server restarts in the middle of a job and the session is picked up again, she wants the interrupted tasks labeled differently from those that ended in the normal way. Until now she has compared timestamps to guess which is which.

Release 0.3.337 of the Claude Agent SDK for TypeScript added two fields to the `task_notification` message that closes a task left unfinished by an earlier process. One is the reason:

```ts
reason: "unfinished_at_resume"
```

The other is `task_type`. Amara's code can check each `task_notification` for that `reason` value, mark the row as interrupted, and show `task_type` beside it so that her team sees what kind of task was cut off.